A deploy pipeline for a fitness-class booking app runs on every merge. Its author wrapped tunnel provisioning in a home-made "already ran" check, fearing that each run would spawn another tunnel.

For MCP tunnels on Claude Platform (research preview) with programmatic access, that guard is unnecessary as long as `data/` is kept. The `setup init` command is idempotent over that directory: a repeat run reuses the tunnel ID and certificate authority (CA) stored there and never creates a second tunnel.

```bash
docker compose run --rm setup
```

A new CA is generated and registered in only two situations: `data/` is empty, or `TUNNEL_ID` has changed. The cap of two active certificates then applies. If both slots are already filled, the developer must revoke one in the Claude Console before running setup.